AI School by MakeBox is a plugin listed in the Claude marketplace on claude.com. Its listing presents it as MakeBox's AI school delivered as an MCP App. A learner who uses it gets a personal learning path along with practical lessons. The lessons cover six subjects: AI assistants, agents, Codex, coding agents, MCP and SaaS. The marketplace page carries an "Add to Claude" link for the plugin.